**Q: Claude Fable 5 versus Opus 4.8 on Python at JetBrains. What were the numbers?**

Claude Fable 5 passed 44.3% and Opus 4.8 passed 28.2%, a 16-point jump, according to JetBrains CTO Vladislav Tankov in the interview Anthropic published on August 13, 2026. He said 44.3% was the best Python pass rate in JetBrains's evaluation suite. Compared head-to-head, Claude Fable 5 solved 18 Python tasks that Opus 4.8 missed and lost only 2. These results come from JetBrains's own evaluation pipeline, which uses large sets of tasks on the company's private repositories, and they are the figures that Tankov reported.